**Not a dimension, yet limited like one**

Five tags and five dimensions are separate allowances in `group_by` for Claude Platform's Usage and Cost Analytics API (beta, header `analytics-usage-cost-2026-08-24`). Project tags and chat and session tags both draw on the first allowance and never on the second. Even so, one tag combination gets the same treatment as adding a dimension such as `model`: the range can't exceed 3 days, and `1h` and `1m` buckets aren't supported. That combination is any additional tag, of either kind, in a request that groups by `tags.claude_apps[<key>]`.